# Troubleshooting: a local Claude Code session has no project option

**Symptom.** You want to bring a session on your own machine into a project, the Claude Code feature (public beta) in which Claude coordinates work across threads, and you can't find a menu item for it.

**Check the submenu.** **Continue in project** and **Move to project** can appear directly in the session's sidebar menu or one level down under **Move**.

**Check your plan.** Team and Enterprise never show **Continue in project**. Team users move cloud sessions with **Move to project**, while Enterprise users bring the work into the project themselves.

**Check Remote Control.** A local session gets **Continue in project** by connecting through Remote Control. Run `/remote-control` in the session, then use **Move > Continue in project** from the session's row at claude.ai/code in a browser. This needs **Require trusted devices** to be off, because a project's Claude can't read the transcript of a session that connected while it was on. Such a session has to be disconnected and reconnected after the setting is off.

**Check the desktop app.** The session's menu there may offer **Move to project**, which turns the local session into a thread. The app archives the original, so with a session that has a worktree, make sure its uncommitted changes are kept first. If part of the session couldn't be moved, the app can leave the original open. Deleting the thread or project later doesn't delete the original.

**Fallback.** With no **Move to project** option, and with **Require trusted devices** on or Remote Control not in use, open or create a project. Either explain the work in the project conversation, or push the branch, add its repository, and tell Claude which branch it is.